Monitoring and desktop security architecture are handled in different guides for Claude Cowork administrators. Someone looking up how Cowork is monitored turns to the "Cowork monitoring reference." A person reviewing the security architecture of Cowork on desktop wants the guide called "Claude Cowork Desktop Security Architecture." Claude Academy points rollout teams to each of them.